**Lifecycle verbs in Claude Managed Agents: list, retrieve, update, archive, delete**

List, retrieve, update and archive are the verbs shared by Claude Managed Agents resources: agents, environments, sessions, vaults and credentials. Delete exists for some resources only. For agents in the Python SDK, `client.beta.agents.list(limit=5)` returns its results in `.data`, and `client.beta.agents.retrieve(agent.id)` returns one agent with fields such as `name` and `version`. Here `agent` is an agent created earlier.

```python
listed = client.beta.agents.list(limit=5)
print(f"workspace has at least {len(listed.data)} agents")
retrieved = client.beta.agents.retrieve(agent.id)
print(f"retrieved agent: name={retrieved.name} version={retrieved.version}")
```